**"Installs code in a way the directory can’t check": lockfiles and text files**

**Installs code in a way the directory can’t check** covers more than commands. The Claude plugin directory's scan also raises it when it can't check a plugin's lockfile, a server's lockfile included, for example because of a Git source, `overrides`, `workspaces`, a second lockfile, or an `.npmrc`. Bring the lockfile in line with the directory's lockfile rules. A text file the directory can't read produces the finding too: save it as UTF-8 under 4 MiB or remove it. With Verified status, new plugins and updates adding these problems are refused.